Elif's logistics dashboard has asked a server for updates more than once, from different parts of the application. When an update arrives, she cannot tell which of those requests it belongs to, so she forwards everything everywhere.

The Model Context Protocol (MCP), version 2026-07-28, tags each message for this purpose. An MCP client opens a notification stream with a `subscriptions/listen` request. Every notification on that stream carries `io.modelcontextprotocol/subscriptionId` in `_meta`, and its value is the JSON-RPC ID of the request that opened the stream. A listen request sent with `"id": 4` produces notifications containing:

```json
"_meta": {
  "io.modelcontextprotocol/subscriptionId": 4
}
```

Elif records the `id` of each `subscriptions/listen` request together with the component that sent it. Looking up the subscription ID on each incoming notification then correlates it with the subscription that produced it.